A ski lodge's guest concierge bot keeps telling visitors about lift schedules from an earlier season. Its developer has been pasting fresh resort notices into the prompt each morning, and guests still ask where the information came from.

The web search tool on the Claude API addresses both complaints. It is a stable tool that lets Claude reach real-time web content directly, so answers can draw on information newer than the model's knowledge cutoff. Responses carry citations to the sources taken from the search results, which gives the lodge something to show its guests. In Python, the developer lists the tool in the Messages API request:

```python
client = anthropic.Anthropic()

response = client.messages.create(
    model="claude-opus-5-6",
    max_tokens=4096,
    messages=[{"role": "user", "content": "Which ski lifts in Zermatt are open today?"}],
    tools=[{"type": "web_search_20250305", "name": "web_search"}],
)
print(response)
```